**Do I have to create the `cma-environment` Secret myself for self-hosted Claude Managed Agents on Kubernetes? I don't have a key to put in it.**

The server install supplies that key. Installing the `cma-server` chart creates the environment `default` and stores its key in the Secret `cma-environment` in the namespace `cma`. From the release archive's top directory, with your `cma-server-values.yaml` ready, run:

```bash
helm install cma-server kubernetes/server/chart --namespace cma-server -f cma-server-values.yaml --wait
kubectl -n cma-server logs job/cma-server-environment-default
```

The second command should print a single line beginning `filled Secret cma/cma-environment`. Should this first `helm install` fail, run `helm uninstall` for that release before trying the install again.